Docker Compose credential cleanup for a compromised MCP tunnel in Claude Enterprise has two parts. First remove the daily renewal, unless you'll reuse the deployment directory. Then delete the `data/` directory, which holds the stored credentials:

```bash
sudo rm -r /path/to/mcp-tunnel/data
```

Put the install's own directory in that command, written as a full path, so that other directories named `data` are protected. If your security team needs evidence, store one copy in encrypted offline storage before you run it.